**Which X.509 extensions belong on each certificate for a hand-provisioned MCP tunnel?**

The manual install of MCP tunnels on Claude Platform (research preview) sets three on each. The CA receives its extensions through `-addext`, so it meets the certificate requirements regardless of a distro's `openssl.cnf` defaults:

```bash
openssl req -x509 -newkey rsa:2048 -nodes \
  -keyout data/ca.key -out data/ca.crt \
  -days 3650 -subj "/CN=mcp-tunnel-ca" \
  -addext "basicConstraints=critical,CA:TRUE" \
  -addext "keyUsage=critical,keyCertSign,cRLSign" \
  -addext "subjectKeyIdentifier=hash"
```

The server certificate takes its three from an extension file, applied at signing with `-extfile data/tls.ext`:

```bash
cat > data/tls.ext <<EOF
subjectAltName = DNS:${TUNNEL_DOMAIN},DNS:*.${TUNNEL_DOMAIN}
authorityKeyIdentifier = keyid,issuer
extendedKeyUsage = serverAuth
EOF
```

Export `TUNNEL_DOMAIN` beforehand so that the Subject Alternative Name covers both the domain and its wildcard.